**Manual certificate renewal on an MCP tunnel's first Compose host**

To replace an expired server certificate on a Docker Compose install of a Claude Enterprise MCP tunnel, confirm two things. The setup component must be the issuer, and you must be on the first host, since added hosts receive a copy and never renew. From that host's deployment directory, call the setup service's `renew-cert` command:

```bash
docker compose run --rm -T setup renew-cert --output=dir:/data --renew-before=720h
```